`onCameraControlRequestReceived(userId, requestType, pHandler)` is the Zoom Meeting SDK callback through which requests to control the local camera arrive. The `CameraControlManager` example class in the Zoom plugin handles it by approving automatically: when `requestType` equals `CameraControlRequestType_RequestControl`, it calls `pHandler->Approve()` on the `ICameraControlRequestHandler` pointer passed to the callback.

```cpp
void onCameraControlRequestReceived(unsigned int userId,
                                    CameraControlRequestType requestType,
                                    ICameraControlRequestHandler* pHandler) override {
    // Auto-approve camera control requests
    if (requestType == CameraControlRequestType_RequestControl) {
        pHandler->Approve();
    }
}
```